**Q: Where does Sonnet fit? Use case and price, please.**

On the Claude API, `claude-sonnet-5-6` is the choice for high-volume production workloads. It costs $2.00 per 1M input tokens and $10.00 per 1M output tokens, half the rates of `claude-opus-5-6` ($4.00 and $20.00), which remains the default for most tasks.

At volume the gap is easy to see. A month with 50M input tokens and 5M output tokens costs $100 + $50 = $150 on `claude-sonnet-5-6` and $300 on `claude-opus-5-6`, before any prompt caching.

With the Python SDK, you select it through the `model` argument:

```python
response = client.messages.create(
    model="claude-sonnet-5-6",
    max_tokens=16000,
    messages=[{"role": "user", "content": "Summarize this support thread"}]
)
```